**Accuracy, cost and speed for a Claude-based classifier**

Accuracy, cost and speed are the three key metrics for evaluating a Claude-based classification system, according to an evaluation answer in the Claude Cookbook guide "Retrieval augmented generation" (July 2, 2024). Each has a concrete measurement. Accuracy is the percentage of correct predictions. Cost is the average cost per classification. Speed is the 95th percentile response time.